**Audience-facing Unity sessions in the Zoom plugin's Video SDK skill**

The Zoom plugin, kept in the `partner-built` folder of Anthropic's knowledge-work-plugins GitHub repository, is a Claude plugin for planning, building and debugging Zoom integrations. Its `video-sdk` skill has a Unity area, which names five high-level scenarios for using the Zoom Video SDK with Unity. In the order given, they are interactive virtual events, training simulators with a live instructor, support walkthrough spaces, product demo theaters, and experimental mixed-reality collaboration.

Two of the five are described in terms of what participants see and control during a session, and they are easiest to learn as a pair.

An interactive virtual event is a session based on a Unity scene. The scene carries branded interaction elements, and the scenario adds two more ingredients: participant controls that operate at runtime, meaning while the session is under way, and custom overlays.

A product demo theater is an interactive demo room that the host controls. Its defining mechanism is the event callback, which is code that runs when an event occurs. In this scenario the callbacks drive three kinds of state: the stage, the spotlight and the audience.

The two descriptions stress different things. The entry for virtual events lists what is present in the session, namely branding, participant controls and overlays. The entry for demo theaters says who runs the room, which is the host, and what changes its state, which is the event callbacks.